Wei uses a screen reader and has a long conversation with Claude about a data pipeline. She needs to find an answer from earlier in the day, reread it slowly, and then get back to the end.

The chat panel of the Claude Code VS Code extension, which works with screen readers from version 2.1.236, gives her three ways to move:

* **Heading navigation** jumps between turns. Each prompt and its reply has a hidden heading labeled with the prompt that started it, so Wei can recognize her own question.
* **Pressing `Tab`** until focus reaches the conversation lets her read at her own pace.
* **Claude Code: Focus Last Message**, run from the Command Palette, takes her to the newest message or to a waiting permission prompt. This command requires extension version 2.1.268 or later.